**Agents have versions and environments do not**

Versioning applies to agents and not to environments in Claude Managed Agents, as the CLAUDE.md of the Eval-Driven Agent Development workshop (anthropics/cwc-workshops) describes it. That difference decides which keys are copied back into each YAML file after creation. An agent's file takes two keys from the response:

```diff
+ id: agent_abc123...
+ version: 1
  name: workshop-pptx-01-polish
```

An environment has no `version` to record, so the returned `id` is the single key written into `workshop-pptx.environment.yaml`.